**Grading a directory, not a single answer**

A coffee-trade newsletter wants an agent that lists roasters in a region, with founding year and website for each. The developer's homemade test asks one trivia question at a time, which says little about whether a long list comes out whole.

Among the benchmarks in Anthropic's cost-and-intelligence guide for Claude Platform, WideSearch has the matching shape. It comes from Wong et al., "WideSearch: Benchmarking Agentic Broad Info-Seeking" (arXiv:2508.07999, 2025). Its tasks are broad web research, and the graded output is a many-row table, scored for completeness and accuracy.

Look at the guide's WideSearch results when comparing effort levels, noting that its effort findings there were measured with Claude Fable 5. Then rebuild the homemade test on the same two criteria: how many real roasters appear, and how many entries are right.